Working from a train with patchy Wi-Fi, Rafael used to see Claude Code stop with "Connection closed while thinking" and had to resend his request. He also saw alarming notices whenever the response went quiet for a few seconds.

Two June 2026 releases addressed this. Claude Code 2.1.181 (June 17, 2026) improved auto-retry so that an API connection dropped in the middle of thinking was retried automatically instead of producing "Connection closed while thinking".

Claude Code 2.1.185 (June 20, 2026) then changed the stream-stall hint, the message shown when the response stream goes silent. Its wording became "Waiting for API response · will retry in …", replacing "No response from API · Retrying in …", and it began triggering after 20 seconds of silence instead of 10. With 2.1.185 or newer installed, Rafael has both changes.